**Built-in tools on Claude Platform: who runs what**

A developer on Claude Platform can always write a custom tool, but some capabilities are needed so often that Anthropic ships them pre-built. These built-in tools fall into two categories, separated by where the tool executes.

*Server tools* run on Anthropic's infrastructure. The developer lists the tool in the `tools` array of a `messages.create` call, and Anthropic executes it. There is no tool code to write, no Python sandbox to host and no search crawler to operate. The main server tools are:

- **Web search**, which searches the internet and returns results with citations.
- **Code execution**, which writes Python and runs it in a sandbox.
- **Web fetch**, which retrieves the full content of URLs.

*Client tools* run wherever the developer's code runs. Memory and bash are two examples. A client tool has the same shape as a custom tool, with one saving: Anthropic publishes its schema and trains Claude on it, so the developer does not define the schema. Execution stays with the developer's code.

| | Custom tool | Client tool | Server tool |
|---|---|---|---|
| Schema | Defined by the developer | Built into Claude | Pre-built; the developer only declares the tool |
| Execution | Developer's code | Developer's code | Anthropic's infrastructure |

Hosting by Anthropic also extends beyond single tools. A server tool hands one capability to Anthropic, while managed agents on Claude Platform apply the same idea to the entire agent.